**Using Anthropic's models under existing AWS controls**

A company may want to build agents, ship AI products to its customers, or give staff a thinking partner while keeping its AWS account, billing, and procurement controls in place. Anthropic says it pairs those controls with its safety-focused frontier models, on production infrastructure that relies on AWS scale and uptime for enterprise workloads. The name Anthropic gives this arrangement is Claude on AWS.